**Q: Somebody mentioned a special build of the Zoom Video SDK package for Zoom For Government. What is it and how do I initialize it?**

It is version `1.11.0-zfg` of `@zoom/videosdk`. The framework-integrations guide in the Zoom plugin for Claude (anthropics/knowledge-work-plugins) gives two ways to use the Video SDK with Zoom For Government (ZFG), and this ZFG-specific package version is the first. Declare it as a dependency:

```json
{
  "dependencies": {
    "@zoom/videosdk": "1.11.0-zfg"
  }
}
```

Then initialize the client with `'en-US'` and `'Global'`:

```javascript
client.init('en-US', 'Global');
```

The guide's second option is a custom web endpoint passed to `client.init`. ZFG use also requires a separate SDK key from marketplace.zoomgov.com.